# How to prepare a pipeline that publishes plugins

These steps apply to uploads through the Plugins API, which requires a Claude Enterprise organization and an Enterprise Admin API key. `POST` endpoints accept the `write:plugins` scope. The codes below arrive in `error.details.error_code`.

1. **Choose where the request runs.** A request sent from a sandbox in which Claude runs code, when that sandbox has restricted network access, is refused with `403` and `sandbox_egress_restricted`. Run the upload step outside the sandbox.

2. **Inspect the `Content-Type` header your HTTP client sends.** Uploads and `validate_archive` requests accept a header with no charset, or with UTF-8, ISO-8859-1, or US-ASCII. Any other charset produces `400` with `unsupported_charset`.

3. **Compare skill names.** A plugin in the library marketplace, which the organization's first upload creates, can collide with an organization skill. When one of the plugin's skills has the same name, the API answers `409` with `skill_name_taken` and puts the name in `details.skill_name`. Print that field in the pipeline log. You can then retry with an upload or version that contains no skill of that name. The alternative is to remove the organization skill in claude.ai.

4. **Give `registration_pending` its own branch.** This code comes with a `503`. It reports that the files were stored and that the plugin's skills could not yet be made available to members. Do not report it as a lost upload. More generally, an upload that ends in a `500`, a `503`, or a lost response might have been stored, so a generic retry loop should not resend it automatically.

5. **Log `request_id`.** The error body includes it, and support requests should quote it.